Claude Opus 4.5 has a context window of 200K tokens, which is roughly 150k words, and a maximum output of 64K tokens. Both limits are lower than those of the current lineup. Claude Fable 5.2, Claude Opus 5.6, Claude Sonnet 5.6 and Claude Haiku 5.5 each have a 1M-token context window and a 128K-token maximum output. The maximum output figures are the limits of the synchronous Messages API.